An on-demand 3D-printing shop wants its quoting agent to accept customers' part drawings, and someone proposes the bucket that already holds website images and archives old objects.

That bucket can't serve as the file store for the Files API (in preview) of self-hosted Claude Managed Agents on Kubernetes. The store must be a private bucket that holds nothing else, with no rules that delete, archive or lock objects. On AWS, it belongs in the same account as the server's identity.

The server's workload identity then needs this access:

| Cloud storage | Access |
|---|---|
| Amazon S3 | Get, put, delete and list objects, and abort multipart uploads |
| Google Cloud Storage | Storage Object User role |
| Azure Blob Storage | Storage Blob Data Contributor role |

The shop creates a new, empty bucket without the archiving rule and grants the row that matches its cloud.